**Q: We're switching on in-app Entra ID sign-in in the Enterprise Admin Console. When will our developers actually notice anything in Claude Code?**

It depends on the Claude Code version and the sign-in flow. In-app sign-in means that Claude Code itself signs developers in to your cloud provider with Google, Workforce Identity, or Entra ID. A developer who is signed in to your organization gets the changes with the first Claude Code version that has your type of in-app sign-in.

The `broker` flow works differently. There, two conditions must both hold: you have allowed browser sign-in in place of the broker, and the developer runs Claude Code 2.1.345 or later. Tell developers before either change arrives, because Claude Code then refuses each prompt until they complete the in-app sign-in.